Keycloak ignores `typ` in the workload authorization grants of a self-hosted Claude Managed Agents deployment, so the realm needs another way to tell a grant apart. The substitute is a claim found only in grants, `platform`, whose value must be `managed_agents`. Enforcing it takes two objects: a client policy with an `identity-provider-alias` condition naming the deployment's provider, and the client profile that the policy applies, which holds a `jwt-claim-enforcer` executor.